**API key, exported token, active profile: when I have all three, which one do the Claude SDK and `ant` actually send?**

The API key. As long as `ANTHROPIC_API_KEY` is set, both the SDK's default client and the `ant` CLI use it and not the access token.

Remove the key and the token takes over. After `unset ANTHROPIC_API_KEY` and an export of `ANTHROPIC_AUTH_TOKEN`, the SDK and the CLI send that token on every call from that shell, whichever `ant` profile is active.

This matters for the Claude Admin API because some endpoints, including service accounts and federation rules, accept only an `org:admin` access token. A leftover key in the environment means your request carries the wrong credential for them.